A construction firm's project tool summarizes subcontractor agreements with Claude Opus 5.6 via the Claude API. The in-house counsel has a one-page checklist of what a good summary looks like: facts right, nothing important dropped, easy to follow. She has no time to apply it to every output each time the prompt changes.

LLM-based grading fits. In this method, an LLM such as Claude evaluates the quality of generated summaries against a scoring rubric. The rubric can be tailored to specific needs, and it can assess key factors such as accuracy, completeness and coherence, which match the counsel's three points.

The developer turns the checklist into the rubric, has Claude grade the generated summaries against it, and uses the grades as one metric in the prompt's empirical evaluation. Counsel can still review a few summaries herself as a validation check before production.